Compare a one-shot question with a long agent session when both carry the same tool definition of about 1,000 prompt tokens. The long session, if it uses prompt caching, pays the cache-read price for those tokens on every request after the first. The one-shot task never reaches a second request, so the fixed cost weighs on it most. This is the cost pattern of the advisor tool, the beta Claude API feature through which an executor model consults a stronger model.